How can a coding agent pass along a follow-up that the user sent while files were being read? With Claude Haiku 5.5 or Claude Sonnet 5.5 on the Claude Messages API, the follow-up travels with the tool output. All `tool_result` blocks come first, and the user's words close the same `user` message as a `text` block, with no `role: "system"` message involved in relaying them.

```json
{
  "role": "user",
  "content": [
    { "type": "tool_result", "tool_use_id": "toolu_02", "content": "..." },
    { "type": "tool_result", "tool_use_id": "toolu_03", "content": "..." },
    { "type": "text", "text": "Rename the helper function while you are in there." }
  ]
}
```